An IT lead is rolling out Claude Code on laptops that reach the company's Claude apps gateway but not Anthropic's own hosts. She worries that first launch will quit with `Unable to connect to Anthropic services`.

Managed configuration handles this. Claude Code skips its first-run check of `api.anthropic.com` and `platform.claude.com` when a managed settings file, MDM policy, or policy helper does either of these:

- sets `forceLoginMethod` to `"gateway"`
- sets `forceLoginGatewayUrl` without `forceLoginMethod`

With either setup, sign-in opens on the **Cloud gateway** screen rather than an Anthropic sign-in method. The check is also skipped when a managed settings source exists on the machine but can't be read, because it may hold the gateway configuration.

Her fleet needs v2.1.247 or later. Earlier versions ran the check under this configuration too and exited when Anthropic's endpoints were unreachable.